While a user approves access on a phone or computer, the TV or kiosk finds out the result by asking Zoom repeatedly. It waits the number of seconds given in `interval`, submits its `device_code` with the grant type shown below, and continues until it succeeds or times out. The Zoom plugin's OAuth flows guide directs these repeated requests to `POST /oauth/token` as the polling step of the Device Authorization Flow.

```javascript
qs.stringify({
  grant_type: 'urn:ietf:params:oauth:grant-type:device_code',
  device_code: device_code
})
```